**Q: Output templates in an Agent Skill: inline, or a separate file?**

It depends on length and on how often the template is used. A short template, meaning a concrete example of the output structure the agent should follow, can sit inline in the skill's `SKILL.md` file. Two kinds belong in the skill's `assets/` directory instead: long templates, and templates that apply only in certain cases. Store those as files in `assets/` and reference them from `SKILL.md`, so the agent loads them only when they are needed. A skill with a brief summary format used on every run and a lengthy format used occasionally would keep the first inline and move the second to `assets/`.